**Q: I need evidence for a design review that a roomier output cap won't raise our cost per solved task. Got any?**

Anthropic tested this on an internal repository-task benchmark, with one attempt per task and each model at its default effort on the Messages API. Costs are at list prices:

| Model | `max_tokens` | Tasks solved | Cost per solved task |
| --- | --- | --- | --- |
| Claude Opus 5.5 | 16,384 | 57.6% | $5.38 USD |
| Claude Opus 5.5 | 64,000 | 75.6% | $5.38 USD |
| Claude Fable 5.2 | 16,384 | 20.3% | $27.96 USD |
| Claude Fable 5.2 | 64,000 | 77.4% | $24.42 USD |

Cost per solved task held steady for Claude Opus 5.5 and fell for Claude Fable 5.2. Compare caps within one model only, because the two models were measured in separate runs.